The `interact` tool in the view-pdf skill (pdf-viewer plugin, anthropics/knowledge-work-plugins) offers five navigation actions. `navigate` takes a page, `search` takes a query, `find` takes a query and is silent, `search_navigate` takes a matchIndex, and `zoom` takes a scale from 0.5 to 3.0. The tool also has one form action, `fill_form`, which fills named fields using this shape:

```
fields: [{name, value}, ...]
```